**I added `tunnel-setup` and `tunnel-ca` to the Argo CD Application for our Claude Enterprise MCP tunnel so that one sync brings up everything. A reviewer objected. Who's right?**

Your reviewer. Both Secrets stay out of the Application's manifests, each for its own reason.

The setup token's Secret (`tunnel-setup`) has a timing problem: the setup component runs before Argo CD applies the manifests, so the Secret has to exist already.

`tunnel-ca`, which you have when using the **Your own CA** option, has a deletion problem: when it's part of the Application, a prune could remove it, and it must stay for as long as your values name it.

Create whichever one your certificate option needs with `kubectl` before you sync.